Claude Platform on AWS doesn't use Admin API keys, and neither does Claude Models on Google Cloud (Anthropic managed). An Admin API key is the kind of key that works with the APIs for managing and reporting on an organization, such as the Admin API. Customers on either of these two platforms use that platform's credentials in its place.